While replacing hand-rolled HTTP code with the Anthropic Python SDK, the maintainer of a trivia quiz bot wonders where to put the old branch that caught failure messages in the middle of Claude's reply.

That branch has no job under the SDK. The Claude Messages API can send an `error` event within a stream, such as an `overloaded_error` during high usage, but an SDK does not hand that event to application code. The SDK ends the stream, and the code that is reading the stream gets an error. Handling therefore belongs around the reading code:

```python
client = anthropic.Anthropic()

try:
    with client.messages.stream(
        model="claude-opus-5-6",
        max_tokens=256,
        messages=[{"role": "user", "content": "Ask me a geography question"}],
    ) as stream:
        for text in stream.text_stream:
            print(text, end="", flush=True)
except Exception as err:
    print(f"\nStream failed: {err}")
```

Only a direct API integration parses `event: error` itself.